Writing, testing, and maintaining code for a huge set of tools is what awaits a developer who integrates Claude with all of GitHub by hand. Repositories, pull requests, issues, projects, and many other areas each call for tool schemas and the functions behind them. That volume of developer-owned code is the problem the Model Context Protocol (MCP) was made to solve, by moving the tools to dedicated MCP Servers.